**Changing an email thread in Zoom Mail**

Updating an existing thread through the Zoom Mail API takes a `POST` request to the thread's `modify` path, with the mailbox in `{email}` and the thread in `{threadId}`:

```
POST https://api.zoom.us/v2/emails/mailboxes/{email}/threads/{threadId}/modify
```

The Zoom plugin for Claude, in anthropics/knowledge-work-plugins, summarizes this call as "Update the specified thread" and recommends confirming the exact scopes on the Zoom API Hub operation page before implementation. Its operation ID is `update_email_thread`.